Only one kind of object is yours to put in the organization's folder of a Google Cloud bucket for Enterprise Frontier Safeguards (beta) customer-owned storage: response files from your team. Everything else in that folder, which carries your Anthropic organization ID as its name, must not be uploaded, edited, relocated or removed by you. Response files have a designated spot inside it, the `review-responses/` path.